**Q: I've lectured for years but never made slides with AI. Do I ask for the entire deck in one go?**

Claude Academy's AI Fluency for Educators course builds a lecture deck in steps. First, share your course context and topic, your presentation style and classroom dynamics, any visual preferences or institutional templates, and what the slides should accomplish versus what you will say aloud.

Next, ask for an initial outline and judge whether the flow is logical and the complexity appropriate. Pick one crucial slide to develop in detail together, explain why certain approaches suit your students, and then combine the results into the full deck.

For the final check, verify factual accuracy, note where images or citations are needed, and document how AI contributed.